The project tags beta on Claude Enterprise plans reports most spend in a project by a tag (a category like `cost_code`) and its value (a code like `CC-1042`). Four capabilities are not included in this beta:

- Tags on a single chat or session
- Splitting spend across tags
- Renaming tags or values
- Spend limits by tag

Tags work only inside projects, and work outside a project doesn't get a tag.